The GPLv3 appendix advises that a program with terminal interaction output a short notice like this when it starts in an interactive mode:

```
<program> Copyright (C) <year> <name of author>
This program comes with ABSOLUTELY NO WARRANTY; for details type 'show w'. This is free software, and you are welcome to redistribute it under certain conditions; type 'show c' for details.
```

The commands 'show w' and 'show c' are hypothetical and should show the appropriate parts of the GNU General Public License. A program's actual commands might differ, and a GUI program would use an "about box". This text is reproduced in THIRD_PARTY_NOTICES.md in anthropics/skills.